**Q: I think something is off with my context in Claude Code, and I'd like to investigate on my own. Is there a built-in command, and did it ever reach Vertex?**

The command is `/context`. Claude Code 1.0.86 added it to help users debug context issues themselves; the changelog's wording is "self-serve debug context issues."

It did reach Vertex. Version 1.0.126 enabled `/context` for both Bedrock and Vertex. A later release, 2.0.8, fixed how the command counted thinking blocks. The order, then, was the introduction in 1.0.86, Bedrock and Vertex support in 1.0.126, and the counting fix in 2.0.8.